Auto-complete shows no constant for the beta header you need, because the header is newer than your Anthropic Java SDK. Upgrading is not the only way forward: the class that represents Claude API beta headers is open, and its factory method takes whatever string you give it. Import `com.anthropic.models.beta.AnthropicBeta` and construct the value yourself:

```java
AnthropicBeta beta = AnthropicBeta.of("some-new-beta-2026-01-01");
```

Once an SDK release ships a typed constant for that header, the constant is preferable to `AnthropicBeta.of(...)`.